**Q: Is it fine to silently truncate a huge accessibility tree before returning it to Claude?**

Truncate, yes; silently, no. For the `read_page` member of the Claude API's browser use tool (`browser_toolset_20260801`), your application should cut the output at 50,000 characters and state in the text that it did, so Claude can ask for a narrower read. Two inputs narrow it. `depth` limits how many levels of the tree come back (at least 1, and 15 by default), and `ref`, an element reference from an earlier result, restricts the read to that element's subtree:

```json
{ "ref": "ref_2", "depth": 5 }
```

The API enforces neither the character cap nor the `depth` minimum, so both belong in your handler.